A vulnerability scan that outlasts its temporary AWS credentials fails, while a job that ends early leaves those credentials valid until their period is up. After a change to `timeout-minutes`, two settings therefore need attention: the credential period should match the new timeout, and the IAM role's maximum session duration must stay at least that long. In Claude Security GitHub Action workflows on Amazon Bedrock, the credential period is the sign-in step's `role-duration-seconds` input.